# How to Authenticate, Then Create, List and Archive Claude API Federation Rules

Federation rules are the workload identity federation (WIF) resources found under `/v1/organizations/federation_rules` in the Claude API. These steps cover the credential and three of the operations.

**Step 1: Choose the right credential.** All eight federation rule endpoints (create, list, get, update, archive, and adding, listing or removing a workspace) demand an OAuth access token with the `org:admin` scope. Admin API keys are not accepted by any of them.

**Step 2: Obtain the token.** It can come from either of two places. One is this login command:

```
ant auth login --scope org:admin
```

The other is a workload identity federation rule.

**Step 3: Create a rule.** Send a POST request to the collection path:

```
POST /v1/organizations/federation_rules
```

**Step 4: List the organization's rules.** Keep the path and switch the method to GET:

```
GET /v1/organizations/federation_rules
```

**Step 5: Archive a rule.** Put the rule's ID in place of `{federation_rule_id}`, append `/archive`, and use POST:

```
POST /v1/organizations/federation_rules/{federation_rule_id}/archive
```

The credential requirement does not change from one step to the next. Creating, listing and archiving each call for the `org:admin` OAuth access token from Step 2, and none of the three takes an Admin API key instead.